**`POST /analytics/metrics/incidents/all` and PagerDuty's analytics endpoints**

`POST /analytics/metrics/incidents/all` returns aggregate PagerDuty incident metrics: MTTA, MTTR and counts. Like all the analytics endpoints, it is available on some plan tiers only, as the pagerduty-api skill in Anthropic's claude-tag-plugins repository notes. Its body:

```
{"filters":{"created_at_start","created_at_end","service_ids"},"aggregate_unit":"day"|"week"|"month","time_zone"}
```

`POST /analytics/metrics/incidents/services` gives a per-service breakdown with the same body shape, and `POST /analytics/metrics/incidents/escalation_policies` gives a per-policy breakdown. Responder workload metrics come from `POST /analytics/metrics/responders/all`.